Thinking blocks from Claude Fable 5.2 and Claude Mythos 5.2 are tied to the account that produced them. A thinking block is the part of a response that carries the model's reasoning, which a client sends back in later turns. These blocks work in the producing account and in any account linked to it. If a different account includes one in a request, the API removes that block before the model receives the input. No error is raised for this, and the request succeeds.